`messages.pop()` is the step that drops the declined user turn in this Anthropic Python SDK pattern for streaming refusals, which are streams that a safety classifier stops. The final message is fetched inside the `with` block, and the branch on `stop_reason` runs after it.

```python
client = anthropic.Anthropic()
messages: list[anthropic.types.MessageParam] = [
    {"role": "user", "content": "How do I prevent buffer overflows in C?"}
]

with client.messages.stream(
    model="claude-opus-5-6",
    max_tokens=1024,
    messages=messages,
) as stream:
    for text in stream.text_stream:
        print(text, end="", flush=True)
    response = stream.get_final_message()

if response.stop_reason == "refusal":
    messages.pop()
    print("\n[This response was stopped. Try rephrasing your message.]")
else:
    messages.append({"role": "assistant", "content": response.content})
```

Any other stop reason appends the assistant's content to the history.